Users on the Pro, Max and Ultra plans who want Claude Code, Anthropic's agentic coding tool, to follow events coming from an MCP server gained that option in version 2.1.349. The capability is event subscription for MCP servers, and it shipped as a beta that users opt into. Documentation is on the MCP page at code.claude.com/docs/en/mcp, and the anthropics/claude-code GitHub issues page was named as the place to share feedback.